Regression tests for a crossword-clue generator compare today's output with saved results. The developer wants to know whether the model name in his test configuration always refers to one fixed version or whether it could come to mean something else. His current workaround is a comment beside the string that reads "don't touch, not sure."

Claude Platform has a page for this question: "Model IDs and versioning", at https://platform.claude.com/docs/en/about-claude/models/model-ids-and-versions. It explains how three things work: model IDs, aliases and pinned snapshots. A model ID is the string that names a model in a request. Claude Sonnet 5.6, for instance, is `claude-sonnet-5-6` on the Claude API and `global.anthropic.claude-sonnet-5-6` on Amazon Bedrock (bedrock-runtime). Reading how aliases and pinned snapshots relate to IDs tells him what his configured string refers to, and the comment can be replaced with a real answer.